**Q: After updating Claude Code I no longer see the thinking summaries while I work. I liked reading those! Are they gone for good?**

They can be brought back. Claude Code 2.1.89 (April 1, 2026) changed thinking summaries so that they were no longer generated by default in interactive sessions. The feature became opt-in, controlled by the `showThinkingSummaries` setting. To restore the summaries, set it to `true` in settings.json:

```json
{
  "showThinkingSummaries": true
}
```

If your settings.json already holds other entries, add the key alongside them. The change of default was announced for interactive sessions, which matches what you noticed after updating.